A university lab administrator, Farid, blocks PowerShell on shared Windows machines. A student's Claude Code background session fails with `EUNKNOWN`, and Farid suspects his PowerShell rule.

On Windows, Claude Code starts its background service (the process that hosts background sessions) through PowerShell so that the service survives closing the terminal. It uses PowerShell 7 when that is installed and Windows PowerShell 5.1 otherwise. When neither can run, Claude Code starts the service directly, so a policy that blocks only PowerShell doesn't cause `EUNKNOWN`.

Farid should check the student's version. Before v2.1.212, Claude Code used only Windows PowerShell 5.1, and blocking it did cause a failure. On v2.1.212 or later, with no npm install running, he should look for a restriction policy that blocks the Claude Code executable itself. His PowerShell rule still has a cost: a service started without PowerShell stops when the terminal closes.